Mei is a data engineer at a logistics company. Her warehouse receives rows from many systems, and she wants each Zoom meeting row to show where it came from and when it was loaded. The `exportToDataWarehouse(fromDate, toDate)` example in the usage reporting guide of the Zoom plugin for Claude prepares records for BigQuery or Snowflake in that way:

```javascript
async function exportToDataWarehouse(fromDate, toDate) {
  const meetings = await getAllMeetings(fromDate, toDate);

  const records = meetings.map(m => ({
    ...m,
    _ingested_at: new Date().toISOString(),
    _source: 'zoom_api'
  }));

  await bigquery.dataset('zoom').table('meetings').insert(records);
}
```

Each record keeps its original meeting fields and gains two more. `_ingested_at` holds an ISO timestamp taken during the export, and `_source` holds `'zoom_api'`. The final call inserts the records into the `meetings` table of the BigQuery dataset `zoom`. Mei must supply `getAllMeetings` and the `bigquery` client, since the example uses them without defining them.